**How to set up user profiles for Claude Models on Google Cloud (Google managed)**

User profiles attribute requests to your end customers by ID. On Claude Models on Google Cloud (Google managed), the profiles are held by an Anthropic organization on a different platform, so setup involves a linking step.

1. **Choose the organization that creates the profiles.** Use an organization on the Claude API, or one on Claude Platform on AWS.
2. **Link your projects.** Every Google Cloud project that will send user profile IDs must be linked to that organization first. Afterward, let your Anthropic account team know which projects you linked.
3. **Use the latest SDK client.** The name depends on the language:

| Language | Client |
|---|---|
| Default name | `AnthropicVertex` |
| C# | `AnthropicVertexClient` |
| Go | `vertex.WithGoogleAuth()` |
| Java | `VertexBackend` |
| PHP | `Anthropic\Vertex\Client` |
| Ruby | `Anthropic::VertexClient` |
| Rust | `vertex::Client` |

4. **Create each profile at sign-up.** A fresh profile may need a minute or longer to reach Claude Models on Google Cloud (Google managed). Creating it immediately before the customer's first request leaves too little time.
5. **Pass the ID on each request.** Supply it through the client's user profile argument, and the client sends the `anthropic-user-profile-id` header. The ID belongs in that header on this platform, and it does not go in the request body.